Morning plant pulse is the scheduled skill chain in the Claude for Manufacturing plugin, running `data-consolidate` and then `daily-production-report`. Of the plugin's five chains, it is the only one with no approval gates anywhere in it. It writes to no system of record, and its dashboard lives in the user's own artifact store. The plugin's README gives this as the reason the chain is safe to run unattended overnight.